Two developers at a logistics startup, one working in TypeScript and one in Python, are reading old project notes. They want to know when they could first call Anthropic's coding tool from their own programs, and why a cost field in an early script has a different name from the later one.

Claude Code 1.0.23 released two SDKs. The TypeScript SDK was started by importing `@anthropic-ai/claude-code`. The Python SDK was started with an install command:

```bash
pip install claude-code-sdk
```

The field name is explained by the release just before. Version 1.0.22 had renamed the SDK's `total_cost` to `total_cost_usd`. A script that reads `total_cost` uses the name from before 1.0.22, while from that release the value was called `total_cost_usd`.